**A session in the life of Claude Code's `telemetry` mod**

The `telemetry` mod, a plugin built into Claude Code, turns `$.telemetry.log` and `$.telemetry.mark` calls into first-party analytics rows that are sent in batches. Its hooks come into play at four points.

1. **`engine.create`.** This step is a fold, in which a hook takes what lies beneath it and hands an interface up. The mod builds its sender over `await next(e)` and hands up:

   ```js
   { ...{ telemetry }, ...beneath }
   ```

   What is beneath is spread last, so an existing `telemetry` there stands, the mod's is added only where none exists, and nothing beneath is replaced.

2. **`session.start`.** The mod hooks this event to learn whether a person is at the prompt.

3. **`telemetry.log` and `telemetry.mark`.** For a call that the mod's gate has let through, these hooks check the entry and queue its row, answering `{ value }`. When the entry breaks a rule, the answer is `{ deny }` with the reason, and the caller's promise rejects naming it.

4. **`session.end`.** Whatever rows still wait are sent.

Throughout, the mod works through the interface that the `engine.create` fold handed it. Apart from its session calls, it uses `settings.read`, `env.get` (for the switches and the describing variables, each by literal name), `fs.read`, `fs.list`, `fs.exists`, `clock.after`, `clock.sleep`, `http.fetch`, and `ui.log`, which writes to the debug log.